The Claude API is the one platform shared by every implementation in Claude for commerce, the open-source blueprint for shopping and merchant agents. The Messages API runtime can run against it, the Claude Agent SDK runtime can run against it, and the Claude Managed Agents path runs on it. Your own gateway is a narrower option: routing through a gateway is something the Messages API and Agent SDK runtimes offer, alongside Amazon Bedrock, Claude Models on Google Cloud (Google managed), and Microsoft Foundry.